**`zoomSdk.config` in the Zoom plugin's In-Client OAuth example**

`zoomSdk.config` is the first call made by the frontend in the In-Client OAuth example of the partner-built Zoom plugin, found in Anthropic's `knowledge-work-plugins` repository. The `zoomSdk` object is imported from `@zoom/appssdk`. The call lists three capabilities, `authorize`, `onAuthorized` and `getUserContext`, and sets `version` to `'0.16'`. It is awaited at the top of `init()`, ahead of the status check and the authorization request.

```javascript
import zoomSdk from '@zoom/appssdk';

async function init() {
  await zoomSdk.config({
    capabilities: ['authorize', 'onAuthorized', 'getUserContext'],
    version: '0.16'
  });
  // ...
}
```